The Rate Limits API requires Claude Admin API credentials. It accepts a Console Admin API key, an access token with the `org:admin` scope, or a personal or service account key scoped to the organization. A personal or service account key carries the permissions of the user or service account it belongs to. Keys scoped to a single workspace, workspace keys included, don't work with these endpoints.